Four zeros appear in the token counts when a memory-curation job in Claude Managed Agents has just been created: `input_tokens`, `output_tokens`, `cache_read_input_tokens` and `cache_creation_input_tokens` are all 0. They sit in the `usage` object of the `dream` resource. The same response reports the selected model as an object, for example `{"id": "claude-opus-5-6"}`, in its `model` field. Dreams are in research preview on the Claude API.